A platform engineer named Daniel moved his team's Claude Code usage to Amazon Bedrock. Tickets followed: features people had seen elsewhere were absent, though nobody had set any opt-out variable.

Claude Code enables certain features through feature flags fetched from Anthropic, and the kind of session can stop that fetch. It is skipped in cases such as these:

- Sessions on a third-party provider, such as Amazon Bedrock, Claude Platform on AWS, Google Cloud's Agent Platform or Microsoft Foundry. The exception is when a host platform that embeds Claude Code sets `CLAUDE_CODE_PROVIDER_MANAGED_BY_HOST`.
- Claude apps gateway sessions.
- Sessions started by the VS Code extension while VS Code's own telemetry setting is off.

Daniel's team falls under the first case, so the gaps are expected behavior on Bedrock and not a broken install.